# The Productboard Connector for Claude

Productboard is a product management platform. Teams use it for three kinds of work: capturing customer feedback, planning features and initiatives, and writing specs. The Productboard connector, listed in the Claude marketplace, lets Claude work directly with the data a team keeps on that platform.

The marketplace listing summarizes the connector's purpose in one line: "Analyze customer feedback, develop your product roadmap, and automate product ops with Claude." Product ops here means recurring operational work for a product team; the listing's examples are creating status updates and flagging stale features.

## Conditions of access

Two conditions govern how the connector is used. The first is a prerequisite: an admin of the Productboard workspace needs to turn on MCP access before anyone can use the connector. The second is a limit on visibility: Claude sees only what the user can see in Productboard. An item that a person cannot view in Productboard is therefore also out of Claude's view when it works for that person.

## Shape of the toolset

A tool is a named operation that the connector makes available to Claude. The listing names 24 of them, and their prefixes sort them into two groups:

| Prefix | Number of tools | One example |
|---|---|---|
| `documents_` | 13 | `documents_get_document` |
| `entities_` | 11 | `entities_search_entities` |

The `documents_` group is the larger of the two by two tools.